`workspaceVmIpv6Enabled`, the Claude Desktop on 3P key that gives the workspace VM an IPv6 address on macOS and Windows, has an earlier name. Before Claude Desktop 19.28495.0 it was called `coworkVmIpv6Enabled`. Later versions read both names, so they recognize a configuration that still uses the older spelling as well as one that uses the current spelling.